**I took a Claude course a while back, and I could swear it lived on its own site, away from the rest of the learning material. Am I remembering that right? How was everything organized before Claude Academy?**

You remember it correctly. Before Claude Academy, courses ran on a separate course site. The remaining learning material was not kept with them: it was spread across claude.com and Anthropic's docs. Claude Academy, which is generally available at academy.claude.com, changed that arrangement by bringing courses, tutorials and completion badges for Claude and AI together in one place on the web.